One-shot sequence loading is the Apollo plugin skill that puts contacts into a user's outreach sequence. Apollo finds the contacts, enriches them, deduplicates them and bulk-loads them into the sequence. The user also gets a full enrollment summary both before and after enrollment. The skill is one of 3 pre-built skills in the plugin, which connects Claude Code and Cowork to Apollo.io.